**While reviewing a pull request for the Anthropic Terraform provider, I noticed a new attribute would put a credential into state. How am I supposed to report that?**

Report it as a blocking finding at Important severity (fix before merge), the same level as a breaking change. That is the instruction in REVIEW.md of anthropics/terraform-provider-anthropic, and the one exception is a pull request that says why the attribute cannot be write-only. The write-up differs from a break finding in two ways. It names the Secrets section of REVIEW.md instead of a break class, and it needs no case in `tools/tfcompat`, the tooling behind CI's `breaking-changes` job.